**Cache diagnostics comes back as `diagnostics: null`, but my Claude API bill says I'm still writing lots of cache. Contradiction?**

There's none. With cache diagnostics, the opt-in server-side comparison available on some platforms, `diagnostics: null` says only that nothing diverged between the two requests before the last breakpoint. It doesn't say that the cache was hit. A request can match its predecessor and still miss: for example, a single turn that appends more than 20 positions pushes the previous cache entry out of the 20-block lookback window (parallel tool-call runs collapse to one position). To confirm a hit, read the response's `usage` object, where `cache_read_input_tokens` counts tokens served from cache and `cache_creation_input_tokens` counts tokens written.